Moving workloads that process protected health information (PHI) into a separate Claude API organization is the remedy when both routes to HIPAA readiness are closed: the Claude Console hides the **HIPAA compliance** card, and a negotiated Business Associate Agreement (BAA) can't enable it either. This state arises when Anthropic has a record that the organization doesn't process PHI. Anthropic adds that record when the company gives the confirmation in order to get Enterprise Frontier Safeguards (EFS), offered in beta as EFS ZDR.